**Do I have to go back to VS Code to get the Claude Code extension?**

*I moved to Cursor a while ago. A coworker told me the Claude Code extension only works in VS Code itself, so I never tried it. True?*

Your coworker is mistaken. The Claude Code extension for VS Code also installs in Cursor and in other editors built on VS Code. For Cursor, open `cursor:extension/anthropic.claude-code` and click **Install**, or search for "Claude Code" in the Extensions view. For other VS Code-based editors, the extension is on Open VSX, an extension registry. Extension marketplaces such as Open VSX are third-party software that Anthropic doesn't endorse, maintain, or audit.